**The fifteen-input floor for Claude app evals**

Fifteen inputs is the approximate lower end of the recommended size for a first eval of a Claude-powered application. An eval here means a set of example inputs, a way to run the app on each, and a way to grade each output. Below fifteen, each case carries so much weight that one flaky case, meaning one whose result varies between runs, swings the whole score and makes it unreliable.